**Q: I set custom headers through an environment variable and Claude Code now says `Invalid ANTHROPIC_CUSTOM_HEADERS · Fix the environment variable`. Is that a network error or a server error?**

Neither. Claude Code counts it as an authentication error, and the message itself points you at the environment variable. A family of credential and header messages falls in the same category:

- `Could not resolve authentication method`
- `Invalid API key`
- `Your apiKeyHelper script is failing`
- `Invalid auth token · Fix external auth token`
- `Invalid ANTHROPIC_CUSTOM_HEADERS · Fix the environment variable`
- `Invalid request header from the environment · Fix the environment variable`

When you look any of these up, treat them as authentication problems, whether you're in the CLI, the Desktop app or a cloud session.